A freelance developer built an assistant for a travel agency and is pleased that Claude asks for many lookups in one turn. Still, token usage is high, because every bulky result passes through the model in full.

This is the trade-off of traditional tool calling on the Claude API. As the Claude Cookbook's Python tutorial of November 24, 2025 explained, traditional tool calling can sometimes batch operations into a single turn, but all raw tool data then travels through the model's context. Programmatic Tool Calling (PTC) avoids that cost: Claude writes code that calls the tools and processes their output in the Code Execution environment. In the tutorial's expense example with `claude-sonnet-4-6`, that code parsed JSON, filtered by status, summed amounts by category and compared them with budget limits without sending raw expense data through the context window. PTC may take more API calls in exchange.